When Claude Desktop on 3P refuses the host of a file exchanged with a managed MCP server, version 19.56994.0 or later records that host's name in `main.log`, found in the logs directory. A server may store its files at an `https` address on a host other than its own, and such a host has to be entered by an administrator under its full name. Doing so also opens the host to Web Fetch and to Claude's shell commands. The place for that entry is the egress allowlist.